An internal developer portal at a bike-rental company has a button labelled "review this code". The Java service behind it has already started a session in Claude Managed Agents (beta), meaning a run of an agent in an environment. The developer now can't see where the actual request text goes.

A user message reaches a Managed Agents session as an event. In the Java SDK, `client.beta().sessions().events().send(...)` takes the session ID and an `EventSendParams`. The message is attached with `.addEvent(...)`, and its text is set with `.addTextContent(...)`:

```java
import com.anthropic.models.beta.sessions.events.BetaManagedAgentsUserMessageEventParams;
import com.anthropic.models.beta.sessions.events.EventSendParams;

client.beta().sessions().events().send(session.id(), EventSendParams.builder()
    .addEvent(BetaManagedAgentsUserMessageEventParams.builder()
        .addTextContent("Review the auth module")
        .build())
    .build());
```

If the portal displays the agent's progress, it should open the session's event stream before making this call, since the stream only delivers events that occur after it opens.